To reach Claude Opus 4.5 through Amazon Bedrock, an application uses either the InvokeModel API or the Converse API. Both belong to the `bedrock-runtime` endpoint, where the model is available. That endpoint identifies models with Bedrock-style IDs, and the one for Claude Opus 4.5 is `global.anthropic.claude-opus-4-5-20251101-v1:0`. Anthropic lists the model's status as deprecated and recommends Claude Opus 5.6 in its place.